An analyst named Ravi notices that his deep-research agent sometimes wraps up with a half-checked answer although he is willing to pay for far more work. He has tried adding "keep going" to the prompt, but the model has no way to know how much room it really has.

Task budgets in the Claude Messages API address this. The parameter `task_budget.total`, set inside `output_config`, tells Claude its cumulative output budget across all turns and all compactions (the server-side summaries of long histories). With that figure Claude can pace itself instead of giving up early. The Claude Cookbook's agentic search harness gives `claude-sonnet-5-5` a total of 3,000,000 tokens and lists the beta `task-budgets-2026-03-13` in `betas`.

```python
output_config = {
    "effort": "max",
    "task_budget": {"type": "tokens", "total": 3_000_000},
}
betas = ["compact-2026-01-12", "task-budgets-2026-03-13"]
```

Ravi passes both values to `client.beta.messages.stream` in the Python SDK.